**Where Compose looks for the stack's secrets**

Before the containers of self-hosted Claude Managed Agents start, Docker Compose needs a database role and password (`CMA_PG_USER`, `CMA_PG_PASSWORD`), a key for model calls (`ANTHROPIC_API_KEY`), a key that applications send (`CMA_SERVER__API_KEY`), and a key that encrypts stored secrets (`CMA_STORE__CREDENTIALS_ENCRYPTION_KEY`). On a first run, the heredoc `(umask 077; set -C; cat > .env) <<EOF ... EOF` writes these five values. On a later run you leave that command out and reuse what is already there. All five sit in `.env`, in the same directory as `docker-compose.yml`.